**Picking a role for a monitoring script that never writes**

A script that only inspects memory stores, deployments and dreams (a research preview feature) on Claude Models on Google Cloud (Anthropic managed) needs the `get` and `list` permissions of `memoryStores`, `deployments` and `dreams`. Should it later create, update, archive, delete, run, pause, unpause or cancel something, it would need `roles/claude.user` or `roles/claude.admin` from the predefined roles. As long as it sticks to reading, the predefined role that fits is `roles/claude.viewer`.